**One rollout or two: timing provisioning relative to SSO**

A Claude or Claude Console organization has to decide both how users log in and how they get provisioned to the organization. Handling the two in a single rollout is the recommended approach where it is possible. In practice, that means implementing the provisioning method (invite only, JIT, or SCIM for Enterprise plans and eligible Console organizations) at the same time as single sign-on (SSO), as part of planning a smooth transition.